**Briefing: three lessons in the On-Call Kit's example log entries**

The incident log template in Anthropic's On-Call Kit (`templates/lessons.md` in anthropics/oncall-kit) ships with entries labeled as examples. Three of them end in a reusable rule.

*A passing pipeline can hide lost coverage.* The example dated 2026-06-30, tagged `#test-failures`, describes tests that should have run being silently skipped after a loader's read-mode flag flipped. The count of executed tests dropped while CI stayed green. The rule it draws is that "a *green* pipeline with a shrinking executed-test set is a coverage incident, not a quiet day."

*Metrics come before theories.* The 2026-06-14 example, tagged `#process`, records an hour spent on a plausible config theory that the metrics didn't support, because config was reviewed before data. Its rule is to query the data first and theorize afterward. Config shows what *could* go wrong, and metrics show what *did*. The entry notes that this lesson was promoted to rule 5 of the kit's CLAUDE.md.

*An impossible result points at the tool.* The 2026-06-08 example is a GOTCHA, the log's one-line format for tool or environment surprises that are not incidents:

```
- GOTCHA ({{date}}): {{the surprise, and the rule it implies — one line}}
```

In this made-up case, the team's code-search tool silently treats files that contain multibyte UTF-8 as binary and returns no matches, and an hour goes to chasing code that only appeared to be reverted. The rule reads: "When evidence says something impossible, suspect the measuring instrument first."